# Lab exercise: a streaming tool-runner loop in Python that survives unparseable input

**Goal.** Using the beta tool runner in the `anthropic` Python SDK, watch events live and keep going when a tool input cannot be parsed.

**Setup.** Decorate your tools with `@beta_tool(eager_input_streaming=True)` so that their inputs stream while being generated. Write a helper, `start_runner(history)`, that calls `client.beta.messages.tool_runner(...)` with `stream=True`, your tools and the messages in `history`. The runner it returns yields one stream per turn.

**Solution.**

```python
history = [{"role": "user", "content": task}]
failures = 0

while True:
    runner = start_runner(history)
    try:
        for stream in runner:
            for event in stream:
                print(event.type)
            message = stream.get_final_message()
            history.append({"role": "assistant", "content": message.content})
            if message.stop_reason not in ("tool_use", "pause_turn"):
                break
            result_turn = runner.generate_tool_call_response()
            if result_turn is not None:
                history.append(result_turn)
        break
    except ValueError:
        failures += 1
        if failures > 2:
            raise
```

**What to notice.**

- The `try` encloses the whole `for stream in runner` loop. Unparseable input never reaches a tool function; it raises `ValueError` during iteration of the per-turn stream.
- `start_runner` sits inside `while True`, so each retry builds a new runner. The old one is consumed and cannot be iterated again, and since Python's runner has no `params` read, `history` is what the replacement starts from.
- Order matters inside the loop: read the accumulated message with `get_final_message()`, append it as the assistant turn, inspect `stop_reason`, and append the `tool_result` user turn only when the turn continues. That call runs the tools, and a paused turn has no result turn, which the `None` check allows for.